**Fullscreen rendering and mid-prompt command matches in Claude Code**

Fullscreen rendering shows mid-prompt command matches, the suggestions for a `/` typed after a space partway through a prompt, as a list that opens while you type. No row is highlighted when it opens, so `Enter` still sends your prompt exactly as written. To use a suggestion, press `Tab` to insert the top match, or move to a row with the arrow keys and press `Enter`.